# Design note: showing where a retrieved answer came from (Anthropic C# SDK)

A support tool retrieves passages from its API reference and passes them to `claude-opus-5-6`. The interface should print each answer with the address of the passage it cites. The design uses `SearchResultBlockParam`, a content block with a `Source`, a `Title`, text `Content` and a citations switch. It lives in the user message's `List<ContentBlockParam>`.

```csharp
using System;
using System.Collections.Generic;
using System.Linq;
using Anthropic;
using Anthropic.Models.Messages;

AnthropicClient client = new();

var response = await client.Messages.Create(new MessageCreateParams
{
    Model = "claude-opus-5-6",
    MaxTokens = 1024,
    Messages =
    [
        new UserMessageParam
        {
            Content = new List<ContentBlockParam>
            {
                new SearchResultBlockParam
                {
                    Source = "https://docs.example.com/api",
                    Title = "API Reference",
                    Content = [new() { Text = "Rate limit: 1000 requests per hour." }],
                    Citations = new() { Enabled = true },
                },
                new TextBlockParam { Text = "How many requests can I send per hour?" },
            },
        },
    ],
});

foreach (var text in response.Content.Select(b => b.Value).OfType<TextBlock>())
{
    Console.WriteLine(text.Text);
    foreach (var citation in text.Citations ?? [])
    {
        switch (citation.Value)
        {
            case CitationsSearchResultLocation s:
                Console.WriteLine($"{s.CitedText} ({s.Source})");
                break;
        }
    }
}
```

The request follows the SDK's usual pattern of an `AnthropicClient` and a `MessageCreateParams` passed to `client.Messages.Create`. Text blocks are selected with LINQ, which is why `System.Linq` is imported.

Each citation is a `TextCitation` union. The design unwraps it with a switch on `.Value`, and `TryPickCitationsSearchResultLocation` is the method-based alternative. The switch leaves room for growth: PDFs would add a `CitationPageLocation` case, plain text a `CitationCharLocation` case, and custom content documents a `CitationContentBlockLocation` case.